**Q: What counts as evidence that a drug may have caused an adverse event?**

The FDA clinical protocol template in Anthropic's clinical-trial-protocol skill quotes three examples from 21 CFR 312.32(c)(1). Example (A) is a single occurrence of an uncommon event known to be strongly associated with drug exposure, such as angioedema, hepatic injury or Stevens-Johnson Syndrome. Example (B) is one or more occurrences of an event not commonly associated with drug exposure but otherwise uncommon in the exposed population, such as tendon rupture. Example (C) is an aggregate analysis of specific trial events, such as known consequences of the underlying disease or events common in the study population independent of drug therapy, indicating that they occur more frequently in the drug treatment group than in a concurrent or historical control group.